Connecting email or Slack to Claude, in addition to a CRM, widens the context available for sales preparation. The CRM captures structured data such as deal size, stage and close date. Email and Slack tend to contain more informal thinking and notes. With these extra tools connected, Claude can find both kinds of information and synthesize structured and unstructured intelligence about deals.